While reviewing a junior colleague's pull request, Elena sees a new tool meant to bundle several requests from Claude on Amazon Bedrock into one call. The draft schema accepts a loose list of tool names and leaves their inputs optional, so the handler can't count on knowing what to pass along.

The batch tool pattern, in which a developer-defined tool called `batch_tool` invokes multiple other tools, uses a stricter shape. Its input has one required property, `invocations`, which is an array. Every item in the array has two string fields, and both are required: `name` is the tool to call, and `arguments` holds that tool's arguments encoded as a JSON string.

```json
"items": {
  "type": "object",
  "properties": {
    "name": {
      "type": "string",
      "description": "The name of the tool to invoke"
    },
    "arguments": {
      "type": "string",
      "description": "The arguments to the tool, encoded as a JSON string"
    }
  },
  "required": ["name", "arguments"]
}
```

Elena asks for this `items` definition and for `"required": ["invocations"]` at the top level of `input_schema`.